**plan-payroll: no payroll connector is not a blocker**

When no payroll connector is present, the plan-payroll skill in Anthropic's Small Business plugin carries on, because the validated run sheet that the owner keys in by hand is a designed path. Before deciding that there is no payroll source, Claude is told to look for QuickBooks Payroll. The skill's reasoning is that a business using QuickBooks often has QuickBooks Payroll even though it does not have Gusto.